# Four mistaken assumptions about agents in Claude Managed Agents

Agents in Claude Managed Agents (beta) are reusable configurations that bundle a model, system prompt, tools, MCP servers and skills, and they carry version numbers. Habits from other APIs lead to wrong guesses about how they change. Snippets use the Python SDK, and some behavior differs on Amazon Bedrock.

**"If I leave a key out of `metadata`, it disappears."** It stays. The platform merges `metadata` one key at a time: keys in the request are added or updated, and the rest are preserved. Deleting a key takes an explicit null value for it, as in `metadata={"team": None}`.

**"Every update call adds a version."** Only a real configuration change does. The API compares the result with the current version, and when nothing differs it creates no version and hands back the existing one.

**"A `predefined_agents` reference with no `version` means always-latest."** `predefined_agents` is the list of other agents under `subagents` or `workflows` in an agent's `multiagent` block. An entry without `version` is fixed to whichever version of that agent is newest at the moment it is set. Versions published afterward are not followed.

**"Archiving is a pause that I can reverse later."** Calling `client.beta.agents.archive(agent.id)` cannot be undone. From then on the agent is read-only, and the API rejects updates to it. New sessions can no longer reference it. The opposite fear is also unfounded: archiving does not stop sessions that already exist, and they continue to run.